# Design note: trimming reasoning in a ticket-triage service

**Situation.** Our service sends support tickets to Claude Opus 5.6 through the Messages API with adaptive thinking, under which Claude chooses for each request whether and how long to reason. Simple tickets feel slow, and one proposal is to add this system prompt line:

```text
Thinking adds latency and should only be used when it will meaningfully improve answer quality, typically for problems that require multistep reasoning. When in doubt, respond directly.
```

**Decision.** We try a lower effort level first. Effort, the control over how readily and deeply Claude thinks, comes in calibrated levels, while a prompt's result depends on its exact words. The prompt line is the fallback, and if it changes nothing we reword it more directly.

**Risk.** Some tickets describe multistep failures. Telling Claude to think less can lower the quality of answers on work that needs reasoning, so speed alone cannot decide this.

**Evidence required before shipping.** One set of tickets runs twice, once with the change and once without. We compare four measures:

1. how often Claude thinks
2. output tokens
3. latency
4. answer quality

**Data source.** Each response reports thinking volume at `thinking_tokens`, nested under `output_tokens_details` in `usage`. A response showing `output_tokens` of 505 with `thinking_tokens` of 163 is an example of the shape. We log the field across a sample of real traffic to see what the change did.

**If the model changes.** On Claude Fable 5.2, Claude Sonnet 5.5 and Claude Haiku 5.5, a prompt does not reliably reduce thinking, and lowering effort is the method to use.